**Piped or redirected Remote Control startup exits with code 1**

Redirecting or piping standard input or standard output means Claude Code has no terminal in which to ask about trust. If the directory isn't trusted yet, Remote Control server mode (`claude remote-control`, alias `claude rc`) therefore stops with exit code 1 and prints `Error: Workspace not trusted`. Trust the directory beforehand: open a terminal, start `claude` in that project directory, and accept the workspace trust dialog. After that, repeat the Remote Control command. The home directory is an exception, since Claude Code never saves trust for it.